**`request_id` on `agent.stream` spans**

`request_id`, found on completed `agent.stream` spans in Claude for M365 OpenTelemetry data, is the link for attributing a session to a user when the spans do not name one. Take the value from one of the session's completed spans and search for the same message `id` in the logs of the service the add-in calls. That service is the gateway, or the cloud provider when the add-in connects to it directly. The match helps only if those logs record the `id` and identify each user; a gateway token shared by all users does not do that by itself.